**`client.user_profiles()` in the Anthropic Rust SDK**

`client.user_profiles()` holds five methods for user profiles in the Anthropic Rust SDK. `create`, `retrieve` and `update` each return a `UserProfile`. `list` returns `Page<UserProfile>`, and `delete` returns `DeletedUserProfile`. The endpoints and params structs are as follows.

| Method | Endpoint |
| --- | --- |
| `create(UserProfileCreateParams)` | `POST /v1/user_profiles` |
| `retrieve(UserProfileRetrieveParams)` | `GET /v1/user_profiles/{user_profile_id}` |
| `update(UserProfileUpdateParams)` | `POST /v1/user_profiles/{user_profile_id}` |
| `list(UserProfileListParams)` | `GET /v1/user_profiles` |
| `delete(UserProfileDeleteParams)` | `DELETE /v1/user_profiles/{user_profile_id}` |